# Pre-launch review questions for an agent that works across days

A team plans to let Claude Opus 5.5 build and test an internal web dashboard over many sessions, using the Claude API's computer use toolset (`computer_toolset_20260801`) for screenshot, mouse and keyboard control. A reviewer should get answers to these questions first.

**When does end-to-end verification run?**
It should run at the start of every session, and not only once implementation is finished. Browser-based checks catch regressions left by earlier sessions that reading the code alone misses. Anthropic's engineering article "Effective harnesses for long-running agents" covers the approach in detail.

**What stops the agent from assuming that a step worked?**
Models using the tool, Claude Opus 5.5 included, sometimes act as if an action succeeded without checking. The prompt should require a screenshot after each step, a one-sentence statement of what it shows and whether the step succeeded, a retry on failure, and no progress to the next step until the current one is confirmed.

**Do batches end with a look at the screen?**
A batch action is a group of calls that the model issues in one turn. To have each one close with a screenshot, the system prompt should say: `End each group of actions with a screenshot so you can verify the result before continuing.`

**Does the dashboard require signing in?**
If so, the risk of a bad outcome from prompt injection is higher. The team should review Anthropic's "Mitigate jailbreaks and prompt injections" guidance before handing over any credentials. When the login is necessary, the username and password are supplied in the prompt, wrapped in XML tags such as `<robot_credentials>`.